A developer who switches from long-term IAM user credentials to an SSO login, and tests Claude Platform on AWS with cURL, has one header to add. Temporary credentials, whether from SSO, STS or an IAM role, require `x-amz-security-token`, while the long-term user credentials called for omitting it. The same switch needs no header change in an application built on the beta SDK clients, because they handle the header according to the credential source.